Reading through logs from a flight-deal bot, a developer notices something odd. Last week she dialed Claude down to save money on its written summaries. Since then the bot has also been running fewer fare searches, and the arguments it passes to the search function are shorter.

This is how the effort parameter works. Effort, set with `output_config.effort` in the Messages API, applies to all tokens in a response. That covers text and explanations, and it equally covers tool calls and function arguments. At lower effort, Claude makes fewer tool calls and keeps them terser.

The bot's search behavior and its prose therefore respond to the same setting. If the reduced searching is acceptable, the lower level saves tokens on both. If the bot needs to search more widely, the developer should raise the effort level.